**Can the app drop its own chat table?**

Couples return to a wedding-planning assistant over many months. Since the Claude API now remembers the conversation between turns, the developer considers deleting the app's messages table.

The table has to stay. Message threads (Messages API beta, header `message-threads-2026-08-12`) are short-lived. The API holds a thread in memory, encrypts it under a server-managed key, and never writes it to durable storage. Deletion happens no more than 1 hour after the thread's last use. When a couple comes back next week, the app loads the saved conversation and sends it in full with `"thread": {"type": "create"}`.

On data handling, message threads are not eligible for zero data retention (ZDR). Using them does not affect the use of other ZDR eligible features.